Changing `name` in `environments/financial-assistant.yaml` resolves a 409 on the environment during provisioning of the copilot-kit-ag-ui quickstart, the finance assistant built on Claude Managed Agents and CopilotKit. The 409 from `ant apply` is a name clash: the workspace already holds an environment called `quickstart-copilot-kit-financial-assistant-env`.